# Residual risk register for a Managed Agents deployment

A residual risk is what remains after a control is in place. This register covers four controls in Claude Managed Agents (beta) for an agent in a cloud environment with `limited` networking.

**R1. Header-only injection on a vault credential**
- *Reduces:* exposure of the key in request bodies, which are often assembled from content that the agent reads.
- *Remains:* sandbox code can use the key on every host the credential allows, and the agent can do anything the key permits.
- *Treatment:* at the service that issued the key, grant only the permissions the agent needs.

**R2. A Claude API key or access token stored in a vault**
- *Remains:* sandbox code can call the Claude API directly to start or delete sessions, use web search and web fetch, or do anything else the credential allows. The agent's tool settings, approvals, and budget do not govern those calls.
- *Treatment:* do not give the agent such a credential. In a `limited` environment, these calls are possible only when `allowed_hosts` lets the sandbox reach `api.anthropic.com`.

**R3. `blocked_domains` on a web tool**
- *Reduces:* access to the listed hosts and their subdomains.
- *Remains:* the same content can arrive from web archives, caches, mirrors, or related domains that nobody listed.
- *Treatment:* name trusted hosts in `allowed_domains` instead.

**R4. `allowed_hosts` as the only limit on web tools**
- *Reduces:* a web tool without its own list returns pages and results only from hosts in `allowed_hosts`. With no entries, `web_search` and `web_fetch` return nothing.
- *Remains:* a host added for a web tool is also open to code in the sandbox.
- *Treatment:* set `allowed_domains` on the tool as well, and add only hosts the agent needs.